Trussi AI, a Claude marketplace plugin for the Trussi roofing CRM (customer relationship management system), covers financial questions as part of what its listing offers. It can pull month-by-month revenue, AR/collections (AR stands for accounts receivable) and marketing-channel performance. It can also review profit analysis, insurance supplements and worksheets, which show signed value, collected and balance due.